Claude in Chrome is a browser extension that all paid Claude subscribers can use. For Google Drive work it relies on the login that the user already has, so there are no API keys to create and no integrations to configure. Setup consists of installing the extension, opening Google Drive in Chrome, and being logged in before the task starts.